A veteran machinist says with full confidence that swapping tools on the three-axis mills takes half a minute, though nobody has timed it. The engineer entering the number into Claude for Manufacturing must decide how to label it. In the plugin's machining data, every setup and tool-change figure carries a basis of `measured` or `assumed`. A ballpark from an estimator is `assumed`, and is never recorded as measured just because it was typed with confidence. The untimed figure goes in like this example row:

```markdown
| VMC-3AX | HAAS-VF4-02, HAAS-UMC-01 | CELL-B | 1.25 | 0.5 | assumed |
```

An assumed figure is named whenever it accounts for a variance. That rule is what makes something like a 36% gap traceable to a guessed tool-change time rather than a mystery.